A warehouse inventory bot cleans up the arguments Claude passes to its stock lookup tool: it uppercases SKU codes and converts quantity strings into integers. The cleanup runs in place on the stored tool call, so the tidied version is what goes back to the Claude API on the next turn.

Under preserved thinking, the API compares the conversation before each replayed `thinking` block with what was there when the block was produced. This is the prefix check. A `tool_use.input` that was re-encoded or normalized no longer matches, and the diagnosis is pattern `tool_use_rewritten`, kind `blocks_modified`.

The bot should echo `tool_use.input` exactly as it was received. Normalization still has a place: make a copy of the input, clean the copy, and execute the tool with it. Input normalizers and `to_dict` calls on tool calls are where to look for this bug.